**Discovery in a case the company is already tracking**

When the company is a party to the lawsuit, a subpoena amounts to discovery in tracked litigation and belongs with the existing matter instead of the inbound items. The way to confirm this is to compare the caption with the matters recorded in the log file `_log.yaml`. A match sends the subpoena to that matter's workflow and leaves the triage as an informational document. These instructions to Claude define how `subpoena-triage`, a skill in the litigation-legal plugin of Anthropic's claude-for-legal repository, handles what it calls a party subpoena.